**Bearer token script or IAM Identity Center sign-in for Claude Desktop 3P**

A script that prints a bearer token is the recommended credential for one AWS provider in the Enterprise Admin Console. You choose the **Helper script** credential kind and enter the script's path, and the provider this applies to is Bedrock Mantle.

Four fields, **AWS SSO start URL**, **AWS SSO region**, **AWS SSO account ID**, and **AWS SSO role name**, configure **Interactive sign-in** through IAM Identity Center. That combination is recommended for Claude Platform on AWS and for Amazon Bedrock with IAM Identity Center.